**Q: I'm new to Zoom chatbots. Can my webhook handler sit on our internal network, or does Zoom need to see it from outside?**

Zoom needs to reach it from outside. The Team Chat / Chatbot deployment guide in the partner-built Zoom plugin, kept in Anthropic's knowledge-work-plugins GitHub repository, lists this as a basic requirement: the webhook endpoint, meaning the URL that Zoom calls to deliver events to your integration, must be reachable by Zoom over public HTTPS. The requirement has two parts. The endpoint has to be public, so an address visible only inside your network falls short, and it has to be served over HTTPS, so plain HTTP falls short too.